# Worked example: adding a claude.ai-hosted marketplace in Claude Code

Priya's terminal sessions sync plugins from her claude.ai account, and she runs a Claude Code version newer than v2.1.273, the minimum for the two claude.ai features below. She wants to install plugins from a marketplace hosted on claude.ai for her account.

She starts by viewing what she already has:

```bash
claude plugin marketplace list
```

The listing shows `Configured marketplaces:` and one `Source:` line for every marketplace she has added. Someone who has added none sees `No marketplaces configured` instead. Because her sessions sync from claude.ai, the text ends with a `From claude.ai:` section, naming marketplaces that claude.ai lists for her account and that she hasn't added yet, git-based and hosted alike. One of the names is `claudeai-organization-library`.

The `--claudeai` flag makes `add` read its argument as the name of a hosted marketplace rather than as a source:

```bash
claude plugin marketplace add --claudeai claudeai-organization-library
```

Her first attempt included `--scope project`, and the command refused it. `--claudeai` rejects both `--scope` and `--sparse`. The marketplace is hosted for her account and isn't declared in a settings file, so a project's `.claude/settings.json` can't carry it to teammates.

To inspect the new entry, she runs:

```bash
claude plugin marketplace list --json
```

The object for this marketplace has no `installLocation`, since no local clone exists. Its claude.ai identifiers, `marketplaceId` and `organizationUuid`, stand in that place, and it also has `status`, plus `scope` if one is recorded. The `From claude.ai:` section is absent from this output, which reports configured marketplaces only.